claude-md-improver, a skill in the CLAUDE.md Management plugin (anthropics/claude-plugins-official), distinguishes five types of CLAUDE.md file. The project root file, `./CLAUDE.md`, holds primary project context and is checked into git and shared with the team. Local overrides in `./.claude.local.md` hold personal or local settings and are gitignored, not shared. Global defaults in `~/.claude/CLAUDE.md` apply user-wide across all projects. Package-specific files at `./packages/*/CLAUDE.md` give module-level context in monorepos. Subdirectory files, in any nested location, carry feature- or domain-specific context.